An employee only three weeks into the job answered a 60-page request for proposal (RFP) with Claude taking the initial pass, as VP of AI Steve Klementowski recounted in an Anthropic case study. The anecdote illustrates a broader figure from the same study: 88% of a workforce of about 1,500 people uses Claude Enterprise every week, and the newest hires are among them. Both the figure and the story come from the cybersecurity company Cyera.